Working out which type of lab instrument produced a raw file is a step that Claude can perform automatically during conversion to Allotrope Simple Model (ASM) JSON or flattened CSV. Where it applies, the parsing is done with allotropy, a library written by Benchling. Both behaviors, the auto-detection and the conditional use of allotropy, belong to the Instrument Data to Allotrope skill (`instrument-data-to-allotrope`).